**Q: I don't have an MCP server yet but want to try my Helm-installed MCP tunnel end to end. What's the smallest thing I can run?**

A one-tool Python server is enough to test MCP tunnels (research preview on Claude Platform). It needs the `mcp` package:

```python
from mcp.server import MCPServer

mcp = MCPServer("hello-server")


@mcp.tool()
def hello(name: str = "world") -> str:
    """Say hello to someone."""
    return f"Hello, {name}!"


if __name__ == "__main__":
    mcp.run(transport="streamable-http", host="0.0.0.0", port=9000, stateless_http=True)
```

Deploy it in the `mcp-tunnel` namespace behind a Kubernetes Service named `hello-mcp` on port 9000. Then route to it in the Anthropic Helm chart's `values.yaml`:

```yaml
gateway:
  config:
    routes:
      echo: http://hello-mcp:9000
```